**A tool entry with no schema**

To give an agent on the Claude API a place for notes that outlast a session, a developer adds a tool entry that is shorter than a custom tool definition. Custom tools spell out a `description` and an `input_schema`, but this entry omits both and carries just a type and a name:

```python
tools.append({"type": "memory_20250818", "name": "memory"})
```

That Python dict declares the memory tool. The model triggers it through an ordinary tool call, the developer's own code supplies the storage behind it, and it works standalone, without a beta header.